An on-call engineer at a logistics company wants a pager alert for the moment the company's inference-data bucket breaks. He notices a true-or-false field in Terraform that seems to say whether the bucket is fine, and he considers alerting on it.

That field is `healthy`, a read-only Boolean on the `anthropic_beta_external_storage` data source of the Anthropic Terraform provider (public beta). The data source describes a bucket in the organization's own cloud account that receives inference data from Anthropic. The field appears as `status.active.healthy`, `status.available.healthy` and `status.draining.healthy`.

It should not drive his alert. `healthy` says only whether the bucket passed its latest recorded check, and the provider's documentation warns: "It can stay `true` after the bucket stops working, so don't use it for monitoring." He can read it as the result of a past check, and his alert needs a different signal.